An operator for a food-delivery dispatch tool wants a fresh credential for the tunnel that connects Claude to her MCP servers. She installed it with Helm using programmatic access, and her first idea is to uninstall everything and start over.

A one-line edit does it. The Anthropic Helm chart for MCP tunnels on Claude Platform (research preview) has a `tunnel.tokenVersion` key in `values.yaml`. Incrementing it rotates the tunnel token on the next upgrade. If the current value is `"1"`, she changes it to `"2"`:

```yaml
tunnel:
  tokenVersion: "2"
```

The rotation happens when she next upgrades the release. The chart's setup component runs again and reuses the tunnel ID stored in the Secret it created at install (`mcp-tunnel` for a release of that name), so it never creates a second tunnel.